To tell whether a failed or refused Claude Code API request came from a user-defined subagent, look for the value `"agent:custom"` in the OpenTelemetry record. Other subsystems show values such as `"repl_main_thread"` or `"compact"`. The attribute holding these is `query_source`. Whether fast mode was on is recorded separately, as `"fast"` or `"normal"`, in the `speed` attribute. Both attributes are part of the `claude_code.api_error` event for failures and the `claude_code.api_refusal` event for refusals.